`block_binding`, a field of preserved thinking on the Claude Messages API, conflicts with turning off thinking: a request that combines the two returns a 400 error. Thinking block clearing has the identical conflict and the identical status code. Thinking is turned off by setting `thinking.type` to the value the model accepts, such as `"disabled"` on Claude Haiku 5.5 or `"between_tools"` on Claude Sonnet 5.5, so a request using either value should leave out both features.